`runner.append_messages(message, tool_response)` lets you supply your own version of a tool result to the beta tool runner in the Claude API's Python SDK, so that the runner does not append the original. Obtain `tool_response` inside `for message in runner:` by calling `runner.generate_tool_call_response()` when `message.stop_reason == "tool_use"`. It is a dict shaped `{"role": "user", "content": [...]}`. Edit its blocks first; this example adds `cache_control` to each `"tool_result"` block for prompt caching.

```python
for message in runner:
    if message.stop_reason == "tool_use":
        tool_response = runner.generate_tool_call_response()
        if tool_response is not None:
            for block in tool_response["content"]:
                if block["type"] == "tool_result":
                    block["cache_control"] = {"type": "ephemeral"}
            runner.append_messages(message, tool_response)
```